A logistics analyst is building an MCP server with a tool that reconciles a month of shipments. The job runs through many steps, and the person who asked for it sees nothing until the end. She wants a way to report how far along the work is.

The `apps-sdk-messages.md` reference of the `build-mcp-app` skill, part of the mcp-server-dev plugin in anthropics/claude-plugins-official, says to emit progress notifications for long-running operations. Both sides take part. The client sends a `progressToken` inside the request's `_meta`, and the server emits each notification against that token. Her handler reads the token and includes it in every update:

```typescript
const token = extra._meta?.progressToken;
if (token !== undefined) {
  await extra.sendNotification({
    method: "notifications/progress",
    params: { progressToken: token, progress: i, total: steps.length, message: steps[i].name },
  });
}
```

Here `extra` is the handler's second argument and `steps` is her list of work.